Scrolling through the Python client's arguments, the author of a crossword-clue generator looks for a switch that says where Claude requests should go. She expects a separate setting and is about to write a wrapper that swaps URLs by hand.

With Claude Models on Google Cloud (Google managed), which Google operates as part of Agent Platform, the region value passed at client creation makes that choice. It selects one of three endpoint types:

- `"global"` selects the global endpoint, which is the recommended type.
- `"us"` or `"eu"` selects a multi-region endpoint.
- A region name such as `"us-east5"` selects a regional endpoint, which serves Claude Sonnet 4.6 and earlier models only.

Her tool has no location constraint, so she passes the recommended value and drops the wrapper:

```python
from anthropic import AnthropicVertex

client = AnthropicVertex(project_id="MY_PROJECT_ID", region="global")
```